If the goal is to write as little authentication code as possible, or to use one pattern across services written in different languages, a SPIFFE workload calling the Claude API should let the Anthropic SDK read its identity token from disk. Every SDK language supports this. The token is a JWT-SVID, and the utility that maintains the file is spiffe-helper. The only other source the SDK offers is a token provider, code that requests the JWT-SVID from the SPIFFE Workload API, which the Java SDK does not accept.